**How to measure cost and quality on your own Claude workload**

Anthropic's published results for cost levers such as effort and multimodel setups were computed at the list prices in force when the tests ran. New models and new prices shift them, and so do your own escalation rate, transcript length, and how cleanly your tasks divide. The four-step method below stays valid when the numbers change.

1. **Build a small suite.** Take a few tasks from production logs, weighted to resemble real traffic. Give each an outcome check, such as tests passing, a ticket being closed, or a row count being correct. Log cost per task next to the score.
2. **Draw the baseline curve.** Run the model tiers at several effort levels instead of only the default, then plot score against spend. Any multimodel configuration has to beat the single model's entire curve.
3. **Add a second model only for a real gap.** When the curve shows a shortfall that effort cannot close, add the multimodel strategy that fits (an advisor consulted on demand, or an orchestrator that delegates bulk work) and run the suite again.
4. **Shadow, then cut over.** Run the winning configuration in shadow on a slice of traffic before switching, and leave the suite running afterward.

Step 1 needs an accurate cost per task. Each Claude API response has a `usage` object with five token counts, and each count has its own rate:

- Uncached input bills at the input price.
- 5-minute cache writes bill at 1.25x the input price.
- 1-hour cache writes bill at 2x the input price.
- Cache reads bill at the cache-read price, which differs by model.
- Output bills at the output price.

Add these amounts over every request in the task. The Usage and Cost Analytics API reports the aggregate.